**Briefing for security leaders: what Anthropic's "Zero Trust for AI Agents" asks of you**

*Regulation.* Anthropic's guide states that, for regulated industries, HIPAA, FINRA, GDPR, FedRAMP, and the EU AI Act already impose requirements that align with Zero Trust. It adds that adoption deadlines are approaching and that, because of competitive pressure, agent deployments aren't slowing down.

*Cost and timing.* The guide makes three points directly to security leaders: the compliance deadlines are real, the threat landscape is moving, and retrofitting controls after an incident costs more than building them now. It offers its framework as a concrete starting point for a security team.

*The minimum has risen.* The framework has three tiers, and Foundation is the one where organizations start. According to the guide, the Foundation floor has been raised in response to AI-accelerated offense. Four controls are now entry requirements, not aspirations:

- short-lived tokens
- cryptographically rooted identity
- identity-based isolation
- automated first-pass triage

*Who is best positioned.* In the guide's view, having the most advanced AI will not necessarily put an organization ahead in this shift. The best-positioned organizations will have two traits. Their fundamentals will be strong enough that AI-assisted scanning finds fewer bugs in the first place, and their agent deployments will have been architected for breach from day one.

*Further reading.* For broader organization-wide readiness, the guide points to the blog article "Preparing your security program for AI-accelerated offense".